# Troubleshooting: Claude for Intune returns to the sign-in screen

**Applies to:** Claude for Intune, the Intune-managed version of Claude for iOS for Enterprise plan organizations (iOS or iPadOS 18.0 or later).

**Symptom:** Sign-in seems to succeed, then the app goes back to the sign-in screen with "Couldn't sign in with Microsoft. Something went wrong."

**First step:** After a single occurrence, have the employee retry on a stable connection. When it happens every time, the fix lies in your Intune or Entra setup. Check both causes below, since fixing one can reveal the other.

**Cause 1 (most common): no app-protection policy applies to the employee.** Confirm each of these:

1. An iOS/iPadOS app-protection policy includes the custom app `com.anthropic.claudeforintune`.
2. The policy is assigned to a user group that contains the employee.
3. No excluded group or assignment filter leaves the employee out.
4. The policy covers all device types, not only Intune-managed devices.
5. The employee holds a Microsoft Intune license.
6. About 30 minutes have passed since your last change.

**Cause 2 (less common): admin consent is missing.** Admin consent is the approval that a Microsoft Entra tenant admin grants for the app, and every organization needs it. Once it is granted, ask employees to delete Claude for Intune, reinstall it and sign in again.

**Telling the causes apart:** In the Microsoft Entra admin center, open "Sign-in logs," then "User sign-ins (non-interactive)," and filter by the application "Claude for Intune (Public)." A failed entry for the resource "Microsoft Mobile Application Management" points to admin consent or a Conditional Access policy. If all entries succeeded, look at the app-protection policy.